`tag_value_not_on_list` is an HTTP 400 project tag error in the Claude API's beta. It means the tag key accepts only its active listed values, or the value that the project already has. The value must be added to the key's list first. If the value is archived, it must be made active again in claude.ai's settings.

```
error_code: "tag_value_not_on_list"
details: BetaTagValueNotOnListErrorDetails
```